The volume graph spec in the claude-tag-oncall plugin's charts reference sets two rules for quoting numbers about an incident metric. Every percentage is attributed to its denominator in the same sentence, which the reference illustrates as "−12% *of what*". Absolute numbers are quoted with their load context. The stated reason is that most metrics follow the daily cycle, so an absolute delta at midnight and one at peak are different claims.